**What `BetaToolRunner.addTools()` accepts (Anthropic TypeScript SDK)**

`addTools()`, part of the `inline-tools-2026-09-15` beta, accepts the same two kinds of input as the `tools` parameter: runnable tools (tools with a `run` function, such as those made by `betaZodTool`) and raw tool definitions. Whichever kind you pass, the model receives the whole definition. Two inputs are excluded: a runnable toolset, and a raw definition of a toolset the runner already has. An `mcp_toolset` definition works only if its server is also in `mcp_servers`, and `addTools()` leaves `mcp_servers` unchanged.